# A conversation about clients that do more than forward a key

*Two engineers are connecting several tools to a Claude Managed Agents session, using `environment_variable` credentials stored in a vault.*

**Priya:** One CLI exits immediately and calls its key malformed. No request went out.

**Tomas:** Inside the sandbox, that variable holds an opaque placeholder. The real secret is substituted at egress, once the request has left. A tool that tests the format locally, say for an `sk-` prefix, tests the placeholder and can fail at startup.

**Priya:** My AWS client does send its request, yet the service rejects it.

**Tomas:** The cause is the same. SigV4 computes a signature from the secret, and the client computes it in the sandbox, so it signs with the placeholder. When vault credentials don't fit, register a custom tool and let our orchestrator, which holds the credential, make the call.

**Priya:** The OAuth client-credentials tool works, at least. It trades the secret for a session token.

**Tomas:** It works, but consider where the token ends up. Substitution runs outbound only, so the token comes back into the sandbox unredacted. We should perform that exchange ourselves and store the resulting token in the vault.

**Priya:** One more. That credential has `"injection_location": { "header": true, "body": false }`, the setting that picks which request parts get the secret. If a tool puts the placeholder in the body, is it dropped?

**Tomas:** No. In a disabled location it is neither substituted nor stripped. The third party receives the placeholder string exactly as the tool wrote it.